**Q: Two coworkers at my company are already MCP Members. Can they just sign off on making me a Member, and later a Maintainer?**

Not as a pair from one company. Under SEP-2148 (the Model Context Protocol's Contributor Ladder, created 2026-01-15), advancement to Member is approved by 2 existing Members or higher who come from different organizations. The alternative is approval by 1 Core Maintainer or Lead Maintainer alone.

Maintainer, the role with merge privileges for owned areas, works differently, and Members can't sponsor it. Advancing to Maintainer needs 1 sponsor who is a Maintainer or Core Maintainer, plus approval from the Core Maintainers.